If an access token turns up in a session's history, in a database backup, or in what was sent to the inference provider, one possible origin in self-hosted Claude Managed Agents is an MCP server's answer. MCP servers are able to put such tokens into tool results and other answers, and removal by the self-hosted server is not guaranteed. Once left in place, the token travels with the history, so workers (the programs that run the agent's shell and file tools) and every reader of that session get it as well.